**I ran `/hookify` and the rule file never got written. What should I check?**

The hookify plugin's `/hookify` command file lists four steps for a failed rule file creation. First, check the current working directory with `pwd`. Second, make sure the `.claude/` directory exists, and create it with `mkdir` if it is missing:

```bash
pwd
mkdir -p .claude
```

Third, use an absolute path if needed, in the form `{cwd}/.claude/hookify.{name}.local.md`, where `{cwd}` is the current working directory and `{name}` is the rule's name. Last, verify that the file was created, using the Glob tool or `ls`.